**When a script gets no usable GitHub token but `gh api` works**

In a Claude Code cloud session, `gh api` can succeed on an attached repository while a script that reads `GITHUB_TOKEN` itself receives no usable token. This happens when neither `GH_TOKEN` nor `GITHUB_TOKEN` was set in the environment and the GitHub proxy authenticates the session, swapping in real credentials on outbound GitHub requests. Having Claude run `echo $GH_TOKEN` identifies the situation: under proxy authentication, both variables read as the placeholder string `proxy-injected`.